**Forum answer: "We use Mythos on Bedrock. Can we switch to Claude Platform on AWS?"**

> Our Python agent uses the SDK's computer toolset with Claude Mythos 5.1 on Amazon Bedrock. Another team wants everything on Claude Platform on AWS. Both are AWS, so is the model support identical?

It isn't, and your model is one of the differences. The browser and computer use SDK toolsets are in beta through the Messages API on both platforms, but Claude Platform on AWS lists no Mythos model for them. Claude Mythos 5.1 and Claude Mythos 5 are on Amazon Bedrock's list only. The gap also runs in the other direction: Claude Opus 5.6, Claude Sonnet 5.6 and Claude Fable 5.2 are listed for Claude Platform on AWS and not for Amazon Bedrock.

**If Mythos matters most,** stay on Amazon Bedrock or choose the Claude API, either Claude Models on Google Cloud offering (Anthropic managed or Google managed), or Microsoft Foundry (hosted on Anthropic). All of these support Mythos 5.1 and Mythos 5. Claude Mythos 5.2 is supported on the same platforms apart from Amazon Bedrock. Microsoft Foundry (hosted on Azure) has no Mythos listing.

**If the platform move matters most,** change to a model that both sides list, so that you can test it on Amazon Bedrock first. Claude Opus 5.5, Claude Opus 5 and Claude Opus 4.8 qualify, as they are supported on every platform that offers the toolsets. Claude Sonnet 5.5 and Claude Sonnet 5 have equally complete coverage. Claude Sonnet 5.6 can't serve for that first test, because Amazon Bedrock is the one platform that doesn't list it, though it becomes an option after the move.